For any question about the Quran, the Claude marketplace carries a plugin whose listing offers it as an AI study companion. The organization named behind that companion is Quran Foundation, identified by the domain quran.org, and the listing calls the companion the official one for quran.com. The plugin appears in the marketplace under the name Quran.ai.